**Resend plugin for Claude: how many skills, and what are they called?**

There are five skills in the Resend plugin for Claude:

- `agent-email-inbox`, for systems where email content triggers actions
- `email-best-practices`, for building email features, deliverability problems, authentication and compliance
- `react-email`, for building HTML email templates with React components
- `resend`, for working with the Resend email API
- `resend-cli`, for operating the Resend platform from the terminal

One of the skills, `resend`, shares its name with the plugin, but it is only one of the five. The plugin, which is listed in the Claude plugin marketplace, also includes the Resend MCP server alongside these skills.